**What a new federation rule must specify**

To define a Claude API federation rule, you state whose tokens it accepts, which conditions apply, what it is called, which scopes it grants and which identity it acts as. These map to the mandatory fields `issuer_id`, `match`, `name`, `oauth_scope` and `target` of the beta endpoint `POST /v1/organizations/federation_rules`. You also say where the rule is enabled, either with `workspace_id` or by setting `applies_to_all_workspaces` to true; leaving out `workspace_id` is allowed only in the second case. The remaining optional fields are `description`, limited to 2000 characters, `token_lifetime_seconds` and `attributes`.